Managed Agents cache entries, the prompt prefixes that prompt caching holds for reuse during Claude agent sessions, use a 5-minute lifetime by default. Caching in Managed Agents is always on and has beta status. It is listed for the Claude API, Claude Platform on AWS, and Claude Models on Google Cloud (Anthropic managed). Both kinds of cache activity, reads from the cache and writes to it, are reported in the session's usage.